**Briefing: when a plugin's MCP integration misbehaves**

*Scope.* This briefing summarizes troubleshooting and error-handling advice for Model Context Protocol (MCP) servers in Claude Code plugins, as given by the mcp-integration skill of the plugin-dev plugin.

*Gathering evidence.* Running `claude --debug` enables debug logging. The log records connection attempts to MCP servers, tool discovery, authentication flows and errors from tool calls.

*A server will not connect.* Confirm that the URL is right, that the server is running if it is a stdio (local process) server, that the network is reachable, and that the authentication configuration is sound.

*Tools are missing.* Verify that the server connected, compare tool names for an exact match, and run `/mcp` to see what is available. Restart Claude Code after any configuration change. Servers start automatically when the plugin is enabled and connect before first tool use, but edited MCP configuration takes effect only after a restart.

*Authentication fails.* Clear cached auth tokens, authenticate again, check the token's scopes and permissions, and make sure the environment variables are set.

*Designing for failure.* The skill sorts errors into three kinds, each with its own handling. For connection failures, commands should offer fallback behavior and tell the user about the problem, and the server URL and configuration should be checked. For tool call errors, inputs should be validated before the call, error messages should be clear, and rate limiting and quotas should be checked. For configuration errors, authors should test connectivity during development, validate the JSON syntax and check the required environment variables.